**Why read-only SFTP doesn't stop Claude Code from editing files over SSH**

An administrator might make SFTP read-only on a remote machine and then find that a Claude Desktop SSH session still changes files. Claude Code works on files directly on that machine, without passing through the SSH server's SFTP service, and some of Desktop's own file handling avoids the service as well. Access of that kind isn't subject to the server's `Subsystem sftp` options, including the read-only flag `-R`.